Reading logs one afternoon, Hana, an administrator at a design agency, noticed a warning: someone had signed in through a Claude Console organization that wasn't on her list, and it had worked. She had expected a block that was announced earlier.

In Claude Desktop v5.11492.0 (2026-11-12), that block came to need a new key for third-party (3P) deployments, `enforceConsoleSignInOrgList`. When it is on and `forceLoginOrgUUID` is set, only listed organizations can use Claude Console sign-in. When it is off or unset, other organizations still work, with a log warning, which is what Hana saw.

She first adds her own Console organization's ID to the list, since an unlisted organization can't use Console sign-in once the key is on. Then she turns on `enforceConsoleSignInOrgList` in the device profile, the only place where it can be set.